The signature `classify_support_request(ticket_contents)` in Anthropic's Python ticket routing example accepts a string of ticket text, and the function returns the summary and the intent that Claude produces. It has one stated exception. A team with an existing automation that routes tickets using traditional ML should follow that automation's signature for its Claude wrapper function instead of the example's.

```python
def classify_support_request(ticket_contents):
    ...
    return summary, intent
```